**Finding members who signed up but never started a course**

A member who joined a Claude Academy course and has neither started a lesson nor taken a quiz there shows as `enrolled` in the Admin API. Starting a lesson or taking a quiz makes the enrollment `in_progress`, finishing makes it `completed`, which is final, and withdrawing makes it `withdrawn`. A reminder tool should also expect unfamiliar values, as Anthropic may add statuses, and count those as not completed. The field that holds all of these values is `status.type`.